**Q: If I turn on `applies_to_all_workspaces` for an `anthropic_federation_rule`, workspaces we create next month are covered too, yes? And what happens to `workspace_ids`?**

Yes, they are covered. In the Anthropic Terraform provider (public beta), setting `applies_to_all_workspaces` to true enables the rule for every workspace in the organization, including workspaces created later.

```terraform
applies_to_all_workspaces = true
```

`workspace_ids` is the read-only list of tagged IDs of the workspaces the rule is enabled for. With `applies_to_all_workspaces` true, that list is ignored at token exchange time, though it may still be non-empty. Separately, the list may be empty for older rules that only carry the legacy `workspace_id` binding.